**How does Claude Code tell that a plugin has an update?**

It compares versions. Claude Code computes a version for each plugin it installs and records the install, including that version, in `installed_plugins.json` under `~/.claude/plugins/`. When you run `claude plugin update`, or when background auto-update runs, Claude Code computes the version afresh. If the result matches what `installed_plugins.json` holds, the cached copy isn't replaced. The same computed version names the plugin's cache directory, so a copied plugin lives at `cache/<marketplace>/<plugin>/<version>/`. Depending on the plugin, the value may be a `version` string its author set or something derived, such as a shortened commit SHA.